What may be changed in the codebase? Which idea gets tried next? Is another round worth spending? When a Claude-powered app is being improved against a fixed eval, the user owns these choices, and they are asked about, not assumed. Firm positions are reserved for how progress is measured and for the test-set result at the end. This division of responsibility is how eval hill-climbing, the workflow behind `/claude-api hillclimb`, operates.